The one-time preparation for offering Enterprise Frontier Safeguards (EFS) to customers on Claude Platform falls to an Organization Admin. That admin carries out each step inside the organization that carries the customers' traffic, and the company doesn't need to repeat the preparation afterward. The steps have a fixed sequence, and the admin keeps to it, since some of the settings chosen along the way can't be undone. Amazon Bedrock uses a separate procedure.